A data analyst has an older work machine and is unsure whether its software is recent enough to connect Claude to a private MCP server. She would rather learn what is missing before anything gets set up.

The `/create-docker-mcp-tunnel` command in the mcp-tunnels plugin opens with a preflight step, in which Claude runs this line and reports what is missing:

```bash
docker --version && docker compose version && openssl version
```

Docker and Docker Compose are required. OpenSSL must be version 1.1.1 or later, because the later certificate commands use the `-addext` option, which is available in 1.1.1+.

If her machine has only `docker-compose` (v1) and lacks `docker compose` (v2), the command tells Claude to use the v1 tool and to tell her so.